`claude plugin validate` reports more about mods in Claude Code 2.1.333. Mods are plugin code that extends Claude Code through hooks and `$` calls.

```
claude plugin validate
```

The command lists the names a mod spells at its `$.command.register`, `$.tool.register` and `$.agent.register` calls. It also lists the mods whose `ui.key` hook may take Enter in the prompt box.